**Q: Claude Desktop on 3P, browser sign-in flow. What callback do I register at the identity provider?**

With `inferenceIdpAuthFlow` set to `browser` (the default) in Claude Desktop on third-party (3P), register this loopback redirect URI with your identity provider:

```
http://127.0.0.1:<port>/callback
```

Microsoft Entra is the exception, because you register it there with no port number:

```
http://127.0.0.1/callback
```

The `inferenceIdpAuthFlow` key, which selects between the system browser and the OS Microsoft Entra broker, has been available since version 2.7032.0. These two URIs belong to the browser flow. The `broker` flow has its own redirect URIs that go on the Entra ID application registration.